Kwame administers the LLM gateway for a marketing group that uses Claude Desktop on third-party (3P). Three copywriters were stopped by `Your context window is full`, which appears when a session's request to summarize its conversation (compaction) fails. In the gateway's logs he finds the response to each session's last `POST /v1/messages` request before the failure: one `401`, one `402`, and one `400`.

A `401`, `402`, or `403` means that the gateway credential expired or that the gateway's quota for the user is spent. For an expired credential, Kwame has the user sign in again or issues a new key. For a spent quota, he raises the quota.

The `400` carries his gateway's own error text, so the gateway itself rejected the summary request, for example on its own request-size or token limit. He raises or removes that limit for these requests.